**`context.notify`**

`context.notify(message, options?)` shows a notification to the user from a listener, an event-driven TypeScript script in the email-agent demo of Anthropic's claude-agent-sdk-demos repository. `context` is the `ListenerContext` passed to the listener's handler. The second argument is optional and has the type `NotifyOptions`, whose `priority` field is also optional and accepts `"low"`, `"normal"` or `"high"`.

```typescript
await context.notify("Notification message", { priority: "high" });
```